After a conference season ends, an events company wants to retire a Claude configuration that was applied to every Slack channel matching a name pattern. The developer on cleanup duty asks the colleague who administers Claude in Slack, and she finds she can't delete it.

Roles in claude.ai explain this. Organization owners and Claude Tag admins create, edit and delete Claude Tag Bundles, the configurations holding instructions, repositories, plugins, credentials and domain entries. One exception applies: when a channel rule, which applies a Bundle to channels by name, covers a Bundle, only an organization owner can delete it. Channel managers and on-call members can make limited changes to some Bundles.

This deletion goes to an organization owner. The same roles tell developers whom to ask when the Claude Tag API (beta, Claude Enterprise organizations only) can't change a Bundle.